**Q: Is polling the Compliance API the only way to collect transcripts? I'd prefer to have them pushed to us as they happen.**

A push-based option exists for Claude Enterprise organizations: an always-allow Inference hooks server. With Inference hooks, Anthropic sends a signed HTTPS `POST` containing the conversation transcript to your endpoint for each governed request and waits for an allow or deny verdict. If your server always replies `{"action": "allow"}` and then saves what it received, transcripts reach you in real time without a polling loop against the Compliance API. The setup needs a public `https://` endpoint that your administrator configures. Enforcement also adds your server's round trip to the latency of each governed request, so reply first and write to storage afterward.